The scope of Access Transparency on Claude Platform starts with manual views, by Anthropic reviewers, of prompt and response content sent through the Claude Messages API or Claude Code sessions. Two lists narrow it. APIs and features count only if zero data retention (ZDR) covers them, as marked in the feature eligibility table of Anthropic's data retention guide. Products and platforms count only if the Surface eligibility table lists them as covered. The feature's listed exclusions, such as automated processing and consumer plans, apply as well.